One researcher applies AlphaFold to identify protein functions, while another develops machine learning architectures for biological data. The first is making discoveries with computational tools, and the second is building new algorithms or models. Both kinds of work belong to the Theory/Computation pillar, as its Logic and Technology dimensions respectively, in the Intuition Pumps framework that Anthropic's Bio-Research plugin includes in its scientific-problem-selection skill.